**Using aiohttp for Claude API calls after upgrading to SDK 1.x**

Sending Claude API requests over aiohttp from Python takes one fewer dependency in version 1.x of the `anthropic` SDK. The transport that `DefaultAioHttpClient()` relies on is now part of the SDK, so the `aiohttp` extra pulls in just the `aiohttp` package:

```
anthropic[aiohttp]>=1,<2
```

The leftover to look for in manifests is `httpx-aiohttp`. When a project listed it only to make that client function, the line can be deleted.